**Q: I work with long documents and keep hitting the model's limit halfway through a chat. Does Claude Academy's "AI capabilities and limitations" teach techniques for this, or only theory?**

It teaches techniques. The limit you're hitting is the context window, which the course describes as the model's working memory: everything it can pay attention to right now. The course teaches three context-placement strategies for working within it: front-loading, chunking and re-supplying critical information. It also teaches a habit aimed at your exact problem, which is to size up a task against the window before you start instead of discovering the limit mid-conversation. Like the other sections, the Working Memory section pairs its short explanation with a hands-on exercise.